Understanding a request takes an AI agent seconds, while human review takes minutes to hours, in Anthropic's outline of how software gets built with agentic coding tools. The full order runs: 1. express intent (minutes); 2. agent understands (seconds); 3. agent implements (minutes); 4. agent tests and documents (minutes); 5. human review (minutes to hours); 6. deploy and ship (minutes); 7. monitoring and observability (continuous); 8. learn and iterate (ongoing). Anthropic's 2026 Agentic Coding Trends Report calls this eight-stage sequence the agentic SDLC, short for software development lifecycle.